**Timeline: The Life of a Spend Cap in the Claude Apps Gateway**

The Claude apps gateway is a self-hosted service that sits between Claude Code and Claude on Google Cloud. The sequence below follows one developer whose Claude Code usage runs through the gateway during a single cap period.

1. **An administrator sets the cap.** It can cover one user, an identity provider (IdP) group or the entire organization, and it can run by day, week or month. If this developer belongs to a group with a monthly cap, the developer inherits that amount as a personal default. Teammates do not draw down a common pool.

2. **Work begins.** The developer can see their own spend directly in Claude Code, which also delivers usage warnings before a limit is hit.

3. **Spend passes 75% of the cap.** Claude Code shows a first warning in the CLI.

4. **Spend passes 95%.** A second CLI warning appears. Both warnings are addressed to the developer, unlike Google Cloud Billing alerts, which are meant for admins.

5. **The cap is reached.** The gateway returns 429 and keeps doing so until the period resets or an admin raises the cap.

6. **The cap is raised, or the period ends.** An increase can be automated. The gateway serves an admin API for spend limits, through which an organization can set and change caps programmatically and script increases, for example as part of a ticketing workflow. The same Admin API can feed spend-limit status straight into the ticketing system.

The 75% and 95% warnings apply when Claude Code on Google Cloud is used with the gateway.